Aisha builds an MCP client for an event-planning firm. A background job has paused with several questions from the server, and she tries to decode meaning from the labels attached to each one, splitting them on dashes and guessing at categories.

Those labels carry no promised meaning. The MCP Tasks Extension, defined in SEP-2663 (created 2026-04-27, Final; the current MCP specification governs later changes), represents a paused job as an `InputRequiredTask`:

```ts
export interface InputRequiredTask extends Task {
  status: "input_required";
  inputRequests: InputRequests;
}
```

The `inputRequests` field holds server-to-client requests that must be fulfilled during the task's execution. Its keys are arbitrary identifiers whose purpose is matching requests to responses. Aisha should treat each key as opaque, using it only to pair a request with the response she sends through `inputResponses` in a `tasks/update` request.